**Moving our token-usage collector to Claude Models on Google Cloud (Anthropic managed). It sends an Admin API key today. What has to change?**

Three things need attention. First, swap the credential: on Claude Models on Google Cloud (Anthropic managed), the call uses Google Cloud credentials instead of an Admin API key. Second, send the request through the organization-level base URL. Third, check the IAM role, because `roles/claude.admin` is the only predefined role that allows this call.

Also confirm that the collector needs only usage data. Of the legacy Usage and Cost API's endpoints, only the usage endpoint is available on this platform. Cost data comes from the Usage and Cost Analytics API (beta) or the **Cost** page in the Claude Console.